**Finding out at launch that prompt caching is off in Claude Code**

A user who launched Claude Code with prompt caching switched off in the environment began seeing a warning at startup as of version 2.1.108 (April 14, 2026). The trigger for that message was caching being disabled via an environment variable matching the pattern `DISABLE_PROMPT_CACHING*`, so those are the variables to check when it appears.